Valuing a company's equity by discounting its cash flows means gathering financials, projecting cash flows, calculating a weighted average cost of capital (WACC) and testing how the result shifts with the assumptions. In Anthropic's anthropics/financial-services repository on GitHub, that work is covered by a skill that pulls data from SEC filings and analyst reports and delivers Excel models with executive summaries, placing the sensitivity analysis at the bottom of the DCF (Discounted Cash Flow) sheet. Built to investment banking standards, it is the dcf-model skill, or "DCF Model Builder", in the model-builder agent plugin.